**Showing Claude's reasoning in a side panel**

*I'm building a chat UI with a collapsible "reasoning" panel, using the Claude API TypeScript SDK and a Sonnet 5 model. Does `thinking: { type: "adaptive" }` alone give me text to put there?*

It does not. The `display` setting inside `thinking` decides whether thinking text is returned. On Fable 5/5.1/5.2, Mythos 5/5.1/5.2, Opus 4.7+ and Sonnet 5+, its default is omitted, so the thinking text comes back empty and your panel would be blank.

Opt in by adding `display: "summarized"`:

```typescript
const response = await client.messages.create({
  model: MODEL_ID, // Sonnet 5+
  max_tokens: 16000,
  thinking: { type: "adaptive", display: "summarized" },
  messages: [{ role: "user", content: "What is 27 * 453?" }],
});
```

Fill the panel from `block.thinking` on each block of `response.content` whose `type` is `"thinking"`.